**Why remote session polls overlap by about 2 hours**

A remote session's `updated_at` in the Claude Compliance API can lag real activity, during a long turn by 1 hour or more, and one session's time may be stored after another's later time. Resuming from the latest timestamp seen is therefore unsafe for a Claude Enterprise export. Take the start of the last run that reached a `null` `next_page` and fetched its transcripts (the first default-order listing qualifies), subtract roughly 2 hours, and pass that as `updated_at.gte` with `order_by=updated_at`. After a run that began at 10:00 UTC, for example:

```bash
--data-urlencode "updated_at.gte=2026-12-03T08:00:00Z"
```